How questions are phrased at a deposition depends on whether the witness is adverse, friendly, neutral, or a corporate representative under 30(b)(6) or a state equivalent. That posture is recorded before any questions appear, alongside five other fields: `Date`, `Witness role`, `Applicable deposition rules`, `Why we're taking this depo` (the goal in one sentence) and `Theory connection` (how the witness fits the case theory). These six fields head the outline template of the `/deposition-prep` skill in Anthropic's litigation-legal plugin, part of the claude-for-legal repository.